`reconnect_max_attempts` caps how many times a Linux Zoom Meeting SDK bot tries to reconnect after losing its connection mid-meeting, and `reconnect_base_delay_ms` is the initial delay for its exponential backoff. According to the Zoom plugin's Linux Meeting SDK bot guide, the attempt cap should go up for unstable networks or critical meetings and down for batch processing or cost-sensitive work. The base delay should go up when network latency is high, as on international links, and down on a local network with low latency.